**Q: My loop checks for `pause_turn` to detect an unfinished advisor call, since I thought that was always the signal. Today I got an advisor block with no result and `stop_reason: "tool_use"`. Is this a bug?**

It's expected behavior, and your check needs to cover a second case. With the Claude API's beta advisor tool (`advisor_20260301`), `pause_turn` appears for a pending advisor call only if none of your client tools is waiting on a result. When the executor, the faster model that consults the advisor, has also invoked one of your tools in that turn, the response finishes with `stop_reason: "tool_use"`.

Run your tool and send back the `tool_result` blocks. The outstanding advisor call then executes at the beginning of that next request.